**Does the results page need a graph?**

Before a team demo, the builder of a language-flashcard generator on the Claude API wonders whether tables alone look too bare, and considers a graph with scores re-sorted from low to high and a projected trend line. For an eval hillclimb, meaning repeated rounds of changing the app and re-scoring it, a custom results page built in addition to `report.html` needs no chart: the variants table and the per-case table are the core, and a chart is optional. When one is drawn, it plots only what was tried in each round, in order. Re-sorted scores and projections therefore stay off it. The page also loads nothing from the network, so the chart cannot rely on a CDN script.